A draft config for a marina's berth-booking assistant describes its tide-table tool server with a `type` of `sse`, an `http://` address and no name at all. A teammate is asked to check it before it goes into a Messages API request.

The entry belongs to the `mcp_servers` array of the MCP connector, the beta feature for reaching remote Model Context Protocol (MCP) servers. Three string fields are required, and the draft gets each one wrong:

- `type`: currently only `url` is supported.
- `url`: the server's URL, which must start with `https://`.
- `name`: a unique identifier, which exactly one MCP toolset in the `tools` array must reference.

The corrected entry:

```json
{
  "type": "url",
  "url": "https://tides.example.com/sse",
  "name": "tide-tables"
}
```

Its single toolset in `tools` is `{"type": "mcp_toolset", "mcp_server_name": "tide-tables"}`.